**Recovering from `transcript_page_read_limit_exceeded` when reading newest first**

*Q: Halfway through a big local session with `order=desc` on the Claude Compliance API, I hit this error code. Should I back off and retry, and what about the messages I've saved?*

Retrying will not help. Switch direction and read the session oldest first. Start a new walk (one pass through the session's pages) on `GET /v1/compliance/apps/sessions/local/{session_id}/messages`, leaving out `page` and either omitting `order` or setting `order=asc`. Follow `next_page` until it comes back `null`.

Keep what you saved. Each message has the same `id` in both directions, so deduplicate on `id` as the new pages arrive. Give this walk a request timeout of at least 5 minutes.